**Briefing for revenue and marketing teams: the Deepline plugin**

*What it is.* The Claude marketplace lists Deepline as a plugin that finds prospects, enriches work contacts and automates go-to-market (GTM) workflows. It also tracks account signals, such as hiring, funding and company news.

*Answering business questions.* The `deepline-analytics` skill is the one to use for questions about pipeline, revenue, funnel, customers or the warehouse, along with business analytics, GTM metrics and RevOps (revenue operations). It triggers on certain phrases, and 'query Snowflake' is one of them.

*Building ad audiences.* Marketers with a customer list have `deepline-ads-audiences`. The skill matches that list against first-party records and creates Google Customer Match or Meta Custom Audiences. It can also replace a Meta audience that already exists.

*Passing results on.* When results are going to other people, the relevant skill is `build-view`. It serves two purposes, sharing results and keeping a recurring report, and it does both through a view. A view has three properties:

1. It is a fixed URL on views.deepline.com.
2. It shows what a Play returns, a Play being Deepline's name for what is run to produce results.
3. It keeps every run as a version.